Someone with network access to the API port of a self-hosted Claude Managed Agents server can load a webpage there without presenting any credential. That page is the server's console, which has no separate listener and is enabled unless you stop serving it. Seeing the page grants no ability to act: each action in the console depends on a sign-in through the identity provider that your organization uses.